**`seconds_since_last_response` and `context_tokens` in Claude Code**

`seconds_since_last_response` gives the wall-clock seconds elapsed since the last response in a resumed transcript. `context_tokens` counts the tokens that the resumed session's first request re-sends as its prompt. Claude Code v2.1.251 or later passes both to `SessionStart` hooks when `source` is `"resume"` or `"fork"` and the transcript has at least one response from Claude. For a session resumed 90 minutes after its last response, part of the input reads:

```json
{
  "seconds_since_last_response": 5400,
  "context_tokens": 182340
}
```